Claude Sonnet 5.6 has a placement caveat for mid-conversation system messages in the Messages API. If a user's question requests only the result of a calculation, and a `role: "system"` entry with instructions or reference text comes right after it, the answer can be wrong. The fix is to move that text into the same user message, ahead of the question:

```json
{"role": "user", "content": "Rate table: standard shipping costs 4.25 per kg.\n\nWhat do 18 kg cost? Give only the number."}
```